**Q: Say one morning's export never arrives. I'd hope Claude for Manufacturing leaves a hole in the trend chart instead of drawing zero output. Does it?**

A: Those are the plugin's rules. Live dashboards follow "absent is not zero," defined in `absent-is-not-zero.md`. A day whose export did not land is stored with `data_complete: false`, and the trend shows a gap for it, never a zero plotted as though the line had stopped. The same principle applies to individual metrics: one that could not be computed is null in the record and blank in the chart.